A developer at an events startup has written a native handler method for the moment a video session is joined, but nothing in her Windows app calls it yet. She still has to attach it to Zoom's native SDK. The C++/CLI example in the Zoom plugin's guide "SDK Wrappers and GUI Integration," in Anthropic's knowledge-work-plugins repository, does this in `ZoomSDKManager::BindEvents()`:

```cpp
void ZoomSDKManager::BindEvents() {
    // Use std::bind to connect native callbacks
    ZOOM_SDK::GetSessionService().m_cbonSessionJoin = 
        std::bind(&NativeEventHandler::onSessionJoin, &NativeEventHandler::GetInst());
}
```

`ZoomSDKManager` is the managed wrapper class, and `NativeEventHandler` is an unmanaged singleton reached through `GetInst()`. The `std::bind` call pairs the member function `onSessionJoin` with that instance and assigns the result to `m_cbonSessionJoin`. The handler then forwards to `ZoomSDKManager::Instance->OnSessionStatusChanged(...)`, which raises an event for C#. The guide counts `std::bind` support among its reasons for choosing C++/CLI, since P/Invoke does not support `std::function` patterns.